**We're moving to a new HashiCorp Vault cluster. If I update `address` in the settings of our self-hosted Claude Managed Agents server, do existing vault credentials keep working?**

No. The `secret_store` section tells the server which secret manager holds vault credential secrets. Once `address` points at another Vault, the server no longer finds the secrets it wrote before the change. The same happens if you remove the `secret_store` section or change any of `type`, `prefix`, `region`, `project`, `vault_url`, `mount`, or `namespace`. The last two, `mount` and `namespace`, are optional HashiCorp Vault settings.

Restoring the old values is the only thing that makes the server find those secrets again, so choose these settings once.